AI Fluency for pK-12 Train the Trainer, the Claude Academy course that equips pK–12 educators to lead AI fluency workshops, is copyright 2026 Anthropic and the American Federation of Teachers. Both organizations are named in the copyright notice. The course is released under the CC BY-NC-SA 4.0 license.